Sorting models by token price, cheapest first, is how the developer of a bicycle-parts compatibility agent picks which Claude model to call. The agent looks up a frame, checks standards and proposes a drivetrain, usually over several turns.

The sort column is the wrong one. Spend on the Claude API is optimized in cost per completed task, not cost per token. A model with a higher sticker price can be the cheaper option if it finishes the job in fewer turns.

For this agent, the task is one customer receiving a correct parts list. The developer should run the same customer questions through each candidate, add up what was billed across all turns, and divide by the number of questions actually resolved. That figure, read together with answer quality, ranks the candidates. The pricier model wins only where the measurement shows it, so neither direction should be assumed.